A contractor for a commercial bakery group wants to script Claude's Slack settings and later pick the script's own edits out of the change history. Her draft plan adds a marker to every instruction text so that she can recognize her work.

She first has to confirm eligibility: the Claude Tag API is a beta feature that only Claude Enterprise organizations can use. Its beta header is `experimental-claude-tag-2026-10-21`.

The marker is unnecessary, because the Activity Feed names who acted. In an event that comes from the Claude Tag API, the actor is an `api_actor` carrying the `apikey_` ID of the organization's Enterprise Admin API key. She can note the `apikey_` ID of the key that her script uses and keep the events whose actor matches it. Events are recorded only while the Compliance API is on for the organization.